**Briefing for administrators: policy changes in Claude Code 2.1.305 and 2.1.307**

Anthropic's changelog for Claude Code, its agentic coding tool, lists several changes in these two versions that affect which settings take effect in an organization.

*MCP allowlists.* An MCP server supplies Claude with extra tools, and `allowedMcpServers` is the allowlist for such servers. Version 2.1.305 stopped applying that allowlist to one group: stdio (local) servers defined in `managed-mcp.json` that use a `${VAR}` reference only in `env`. A server of this kind that your allowlist left out now loads on upgrade. To keep it off, name it in `deniedMcpServers`.

*Plugins mounted by Claude Desktop.* Also in 2.1.305, plugins that Claude Desktop mounts by path were changed. When the organization's managed settings set `allowManagedPermissionRulesOnly`, those plugins no longer keep their `allowed-tools`.

*Screen reader settings.* The `axScreenReader` setting, and `CLAUDE_AX_SCREEN_READER` when it is placed in a settings `env` block, now apply only from user settings, managed settings or settings passed with `--settings`. The changelog lists this under 2.1.307 and notes that it has held since 2.1.305.

*Visibility into blocked calls.* Version 2.1.307 added an OpenTelemetry event named `claude_code.safety_event`. It is emitted for each tool call that was stopped, prompted or sent back by one of five mechanisms: a permission rule, auto mode, a safety check, a hook or the sandbox.

The MCP change is the one that can turn something on during an upgrade, so compare `managed-mcp.json` with both server lists before moving to 2.1.305 or later.